# Troubleshooting: interceptor problems after upgrading the Claude Java SDK from v2

These entries apply to the Claude Java SDK release that uses API version `2026-10-21`. An interceptor is code you supply that sees an `HttpRequest` on its way out and can rebuild it.

## The request carries two `anthropic-version` values

**Cause:** Your interceptor sets the version with `putHeader`. Under v2, the backend attached the default `anthropic-version` header once the interceptors had finished. The client now attaches it ahead of them, so the header is already present and `putHeader` puts a second value beside it.

**Fix:** Switch to `replaceHeaders`.

```java
// Before
request.toBuilder()
    .putHeader("anthropic-version", version)
    .build();

// After
request.toBuilder()
    .replaceHeaders("anthropic-version", version)
    .build();
```

## An interceptor test fails with `IllegalStateException` at `build()`

**Cause:** The test constructs its own `HttpRequest` and never sets a base URL. Version 2 tolerated this and left `baseUrl()` as `null`. The new release throws instead. Only requests you construct yourself are affected, because SDK-built requests had a base URL all along.

**Fix:** Supply the URL on the builder.

```java
HttpRequest request = HttpRequest.builder()
    .method(HttpMethod.GET)
    .baseUrl("https://api.anthropic.com")
    .build();
```

## An interceptor sees a version header it did not see before

**Cause:** This is the expected result of the new ordering. Because the default `anthropic-version` is added first, it is visible to interceptors. Update any interceptor logic that assumed the header was absent from requests coming from the client.